**Q: I switched on GitHub analytics for Claude Code about an hour ago and the contribution numbers are still blank. Did I miss a sync button?**

An empty view after one hour is within the normal window. Once contribution metrics (the public beta for Team and Enterprise organizations that tracks GitHub shipping activity with and without Claude Code) are set up, they start populating automatically. Data can take up to 24 hours to show, because the dashboard currently processes data once daily. Should it stay empty beyond that while the app is authenticated, confirm that the Claude GitHub App is installed and that your team has begun using Claude Code.